**Check `type`, not `content[0]`, in MCP connector responses**

The `type` field is the way to find a block in a response from the Messages API's MCP connector (beta), which calls remote Model Context Protocol servers. With the `mcp-client-2026-09-15` or `mcp-client-2026-11-21` header, the response can begin with `mcp_tool_listing` blocks, which record each server's tools, so `content[0]` may not be the block you expect. In the Python SDK, where `first` is a response from `client.beta.messages.create`:

```python
listing = next(block for block in first.content if block.type == "mcp_tool_listing")
```